**Q: If I turn on a new connector for Claude Cowork, it stays hidden until I assign it to people one by one, right?**

No. A connector, which links an app or service to Claude, is governed first by an org-wide on/off switch and then per group through custom roles. The moment you enable a new one, everyone on a built-in role gets it, along with everyone whose custom role allows it.

Because access lands for all of those users together, plan your rollout communications with that timing in mind. Limiting a connector by group is done through custom roles, and those apply only to users whose role is set to Custom. Many connectors also remain unusable until each user links their own account.